**Where Claude Code's operational telemetry events go**

Whether Claude Code sends operational telemetry events to Datadog depends on how the CLI connects. With Amazon Bedrock, Google Cloud's Agent Platform, or Microsoft Foundry configured, it doesn't send them. Through the Anthropic API, or through an LLM gateway set in `ANTHROPIC_BASE_URL`, it does, unless `DISABLE_TELEMETRY` or `DO_NOT_TRACK` switches them off. The destination for these optional events is `http-intake.logs.us5.datadoghq.com`.